**`PreToolUse` hooks and critical-path deletions**

A `PreToolUse` hook in the Claude Agent SDK runs at the first step of permission evaluation and can return `allow` for a tool call. That `allow` has a limit for deletions: it can't approve an `rm` or `rmdir` command when Claude Code recognizes the command's target as a critical path. One example of such a command is:

```bash
rm -rf ~
```